Unchanged p50 and p90 latency after adding a hard cutoff to a Claude API workload is not a sign of failure. A cutoff placed above the needs of healthy tasks seldom shifts those percentiles, and the worst case is the measure to look at. This holds for any stop, the term for a limit enforced outside the model: a task timeout, a call cap or `max_tokens`.